Once a `runc` RuntimeClass exists in the Kubernetes cluster, self-hosted Claude Managed Agents sandboxes still have to be pointed at it. On Amazon EKS, the sandbox chart also has to be kept from creating its own class. Three lines in the sandbox values file, `cma-values.yaml`, do both for the standard container runtime:

```yaml
runtimeClass:
  name: runc
  create: false
```

The class is selected by `name`, the chart's own class creation on EKS is stopped by `create: false`, and both belong to the `runtimeClass` block.